# Worked example: memory endpoints in the beta Bedrock API

A developer wants to exercise the memory endpoints in the beta Bedrock API. Memory stores, memories and memory versions are three of the object types that the reference in the Claude Platform docs lists under the `/anthropic/v1/` prefix, alongside agents, sessions, session events and session threads.

She begins with a store, creating one and then listing stores to see it.

```
POST /anthropic/v1/memory_stores
GET  /anthropic/v1/memory_stores
```

To retrieve that one store she sends `GET` to `/anthropic/v1/memory_stores/{memory_store_id}`, and to update it she sends `POST` to the same path.

Memories live inside a store, so their paths carry the store's identifier. She creates a memory, lists the memories in the store, retrieves one and updates it.

```
POST /anthropic/v1/memory_stores/{memory_store_id}/memories
GET  /anthropic/v1/memory_stores/{memory_store_id}/memories
GET  /anthropic/v1/memory_stores/{memory_store_id}/memories/{memory_id}
POST /anthropic/v1/memory_stores/{memory_store_id}/memories/{memory_id}
```

Next she turns to memory versions. Their path sits directly under the store, with no `memory_id` in it. She lists versions, retrieves one and tries the redact operation on it.

```
GET  /anthropic/v1/memory_stores/{memory_store_id}/memory_versions
GET  /anthropic/v1/memory_stores/{memory_store_id}/memory_versions/{memory_version_id}
POST /anthropic/v1/memory_stores/{memory_store_id}/memory_versions/{memory_version_id}/redact
```

For cleanup, a `DELETE` on the memory's path deletes the memory. The store offers two operations: `DELETE /anthropic/v1/memory_stores/{memory_store_id}` deletes it, and `POST /anthropic/v1/memory_stores/{memory_store_id}/archive` archives it.